"The sanctioned escape hatch" is Section 3 of the Claude Code Migration Kit's RULEBOOK.md template. It gives translations that can't be expressed safely exactly one pressure valve, which must be used visibly. Every use carries a justification comment in this form:

```
// SAFETY: <why this is sound>
```

The template's example allows `unsafe` where the original code was already unsafe, and never as a way to silence the borrow checker on safe logic.